The `diagnostics` field of a streamed Claude API response arrives in full on the `message_start` event. It holds the result of cache diagnostics, which compares a request with the previous one to explain a prompt cache miss. In the Anthropic Python SDK, iterate `stream.text_stream`, call `stream.get_final_message()`, and inspect the message. Below, `r1` is the earlier opted-in response, `messages` is the conversation so far, and `SYSTEM` is the system prompt.

```python
with client.beta.messages.stream(
    model="claude-opus-5-6",
    max_tokens=1024,
    cache_control={"type": "ephemeral"},
    system=SYSTEM,
    messages=messages,
    diagnostics={"previous_message_id": r1.id},
) as stream:
    for text in stream.text_stream:
        print(text, end="", flush=True)
    r2 = stream.get_final_message()

print(r2.diagnostics)
```